A security engineer watches one dashboard for activity across all company tools, and Claude's use inside Outlook is missing from it. So far he has been asking team leads by email how their people use the add-in.

If his company is an Enterprise organization, it can route audit telemetry from Claude for Outlook to its own OpenTelemetry collector. A collector is a service that receives telemetry, and this one lets him integrate the data with a SIEM (security information and event management system) or an observability platform. Setup consists of configuring a custom OpenTelemetry collector, which Anthropic covers in the guide "Configure a custom OpenTelemetry collector". The plan is the thing to check first. Pro, Max, and Team plans have no observability or audit export for Claude for Outlook, so on those plans the feed to his dashboard is not available.